**Q: I'm pretty new to Python. What's the shortest way to open a PDF, see how many pages it has and grab all the words, the way Anthropic's PDF skill does it?**

The quick start of the `pdf` skill in Anthropic's anthropics/skills repository uses the pypdf library. `PdfReader("document.pdf")` opens the file, and the reader's `pages` attribute holds its pages, so `len(reader.pages)` is the page count. To collect the text, loop over `reader.pages` and call `page.extract_text()` on each page, adding each result to one string.

```python
from pypdf import PdfReader, PdfWriter

# Read a PDF
reader = PdfReader("document.pdf")
print(f"Pages: {len(reader.pages)}")

# Extract text
text = ""
for page in reader.pages:
    text += page.extract_text()
```